Managed settings for models in Claude Code, such as `availableModels` in `managed-settings.json`, apply only to local Claude Code sessions in the terminal or IDE. They don't apply to cloud sessions or to Claude Code in Claude Desktop. Because of that limited reach, Anthropic recommends that Enterprise plan organizations use model access settings alone, configured in Organization settings > Models, to get consistent behavior across all Claude Code surfaces.